`ask-caisey.md` in the Claude for Financial Advisors plugin gives a general pattern for any household schema (the list of fields a read was handed) that has no template of its own. Claude writes "For {household}, please give", where `{household}` is the subject. It then lists each field in plain words, in the order it was handed them. The question to CAISey, CAIS's assistant, ends with the identity request, the sentence that asks CAISey to name the household it is answering about.